# Time limits on the Claude Code self-hosted runner

The self-hosted runner is the process that executes Claude Code cloud sessions on your own Linux or macOS hosts. Self-hosted environments are in public beta on Team and Enterprise plans. Several runner flags are timers, and each measures something different.

One timer applies to the runner itself. `--exit-if-unused-min <n>` makes a runner exit once it has polled for N minutes without ever being assigned work, which lets an autoscaler scale down. Its default of `0` disables it.

A second timer measures the wall-clock life of a session. `--kill-session-after-min <n>` is a safety limit for stuck sessions, and it is also disabled at its default of `0`. Its effect depends on the version. From Claude Code v2.1.260, a session that reaches the limit is released, so it can resume on its user's next message. The runner terminates it only if it is still on the runner when the grace window set by `SELF_HOSTED_RUNNER_MAX_LIFETIME_GRACE_MS` ends. Versions before v2.1.260 terminated the session at the limit.

The last pair concerns idle sessions. `--release-idle-session-min` frees a session's slot after a period of inactivity, and `--hold-idle-file <path>` delays that release: it names a file that your host keeps changing to hold an idle session on the runner. It is unset by default. The hold has a ceiling, `--max-hold-min <n>`, which releases a held session anyway N minutes after it went idle and defaults to `1440`. A value at or below `--release-idle-session-min` holds nothing, and `0` turns the hold off. Both hold flags require Claude Code v2.1.311 or later.